Owners who print documents, attach them to emails or edit them by hand before sending are the ones Anthropic's Small Business plugin matches with Word (.docx) files. Those who paste text into a job board, an ATS (applicant tracking system) or a CMS (content management system) are matched with plain markdown or text. The plugin's `document-format.md` file holds that most owners, most of the time, want something simple to view, shareable by link and free of downloads. On that reasoning it names the styled HTML artifact as the default format.